**I'm reading Claude Academy on the Spanish pages, but the video is in English. I assumed every translated page had dubbed audio. Is something broken?**

Nothing is broken. Dubbing on Claude Academy covers four languages: German, French, Japanese, and Korean. It applies to most videos in two courses, Claude 101 and AI Fluency: Framework and foundations. Almost everywhere else the video plays in English, and that includes Spanish and Chinese pages.

The transcript may help you instead. Not every video has one, but when there is a transcript it is usually translated, and you'll find it under the video player.